Enter Full Screen and Exit Full Screen arrived as an item in the View menu of Claude Desktop in v1.28929.0, released on 2026-08-11. The item takes the app into full screen and brings it back out. That release also gave Claude Desktop the standard macOS full-screen keyboard shortcut, so Mac users gained both a menu route and a keyboard route.